The `pyvar-arch-storage` skill, part of the Pyvar Arch Storage plugin in the Claude marketplace, describes how the pyvar project stores results. According to the skill's description, that storage includes the fail-open Redis result cache, SQLAlchemy async models and the `VaRJob` audit table. These are among the components the skill's architecture notes cover for pyvar contributors.